**Exact request for `cmek_preserve` events, please. URL, params, headers.**

Send a GET request to the Compliance API Activity Feed and filter on the activity type:

```bash
curl --fail-with-body -sS -G \
  "https://api.anthropic.com/v1/compliance/activities" \
  --data-urlencode "activity_types[]=cmek_preserve" \
  --data-urlencode "limit=50" \
  -H "x-api-key: $ANTHROPIC_COMPLIANCE_ACCESS_KEY" \
  -H "anthropic-version: 2026-10-21"
```

The `activity_types[]=cmek_preserve` parameter selects Access Transparency preservation events, which record Anthropic keeping specific content beyond the standard retention window. This example also sets `limit=50`. The `x-api-key` header carries your Compliance Access Key, and `anthropic-version` is `2026-10-21`. To list human views by Anthropic personnel, use the same request with `activity_types[]=anthropic_access`. The Compliance API must be turned on for you to read either type.